**Opening a pane and filling it are two steps in a Claude Code mod**

The contents of a mod's pane come from a hook on the `ui.render` event, which Claude Code fires to ask what belongs inside. A mod (a Claude Code plugin with hook code) needs that hook because the step before it supplies no content at all. That earlier step merely lets Claude Code know there is a pane, and in JavaScript it is the `$.ui.open` call, often made from a `command.run` hook.